**Q: I'm building a little agent with the browser toolset in the Claude Messages API, and I'd love to know how it sees, opens and gets rid of tabs. What's available?**

Three tools cover those jobs. `list_tabs` lists all open tabs and gives each tab's tab_id, title and URL. `new_tab` opens a new empty tab and returns that tab's tab_id. `close_tab` closes a tab, and its input takes a `tab_id` string naming the tab to close. The tab_id ties them together: both `list_tabs` and `new_tab` report tab IDs, and `close_tab` needs one. A fourth tool, `switch_tab`, makes a given tab the active one.